**No need to finish every answer first**

A user asks a follow-up question while two tool calls are still unanswered. The client can send that message right away. It should also be ready for the thread to return to `running` once just one call is answered, or even when the client has sent nothing at all. This is how `requires_action` behaves in a Claude Managed Agents (beta) session with async tools, where the agent keeps working during its calls.